**`session_store` and `load_timeout_ms` (Claude Agent SDK for Python)**

`session_store` is a `ClaudeAgentOptions` field of type `SessionStore | None`, default `None`. It mirrors session transcripts to an external backend so that another host can resume them. `load_timeout_ms` is an `int` measured in milliseconds, default `60000`. It is the timeout applied to each call of `session_store.load()` and `list_subkeys()` during resume materialization.

```python
from claude_agent_sdk import ClaudeAgentOptions

options = ClaudeAgentOptions(
    session_store=my_store,  # a SessionStore
    load_timeout_ms=60000,
)
```